**Q: I'm new to healthcare tech. What's the contract a vendor needs before handling patient data, and did it slow Curative down in adopting Claude?**

It is called a Business Associate Agreement (BAA), the contract that HIPAA requires before a vendor can handle protected health information (PHI). Curative, a health insurer that builds agents on Claude, said signing BAAs has gotten easier. Its CTO, Isaac Turner, credited Anthropic in particular: "Anthropic especially has been very good about getting HIPAA-compliant versions of the latest services out very quickly." He added, "We've been able to onboard these new technologies very quickly despite it being regulated." Those statements are Curative's account of its own experience.